**Q: What scores well on detectability?**

In the `/ip-legal:invention-intake` skill from Anthropic's claude-for-legal ip-legal plugin, the detectability screen asks whether you could tell if a competitor infringed your invention. Four kinds of invention get a ✓ for high detectability. A consumer product qualifies when the invention is visible in the product. A published API, SDK or protocol qualifies because it shows in network traffic or integration docs. A physical mechanism in a distributed product counts because it can be reverse-engineered. The fourth is compiled code with distinctive signatures in a distributed binary.